**Schema Note: An Inbox Table for Managed Agents Webhooks**

Our receiver writes each verified Claude Managed Agents webhook into an inbox table, and a worker processes the rows. This note explains the columns.

```sql
CREATE TABLE webhook_inbox (
  event_id    TEXT PRIMARY KEY,
  event_type  TEXT NOT NULL,
  resource_id TEXT,
  occurred_at TIMESTAMP NOT NULL,
  processed   BOOLEAN NOT NULL DEFAULT FALSE
);
```

**`event_id`** holds the payload's top-level `id`, the same value as the `webhook-id` header. It identifies the event, not the delivery, so a second copy collides with the primary key and is ignored. Including `webhook-timestamp` in the key would defeat this, because that header changes from one attempt to the next.

**`event_type`** is `data.type`, for example `session.outcome_evaluation_ended`.

**`occurred_at`** comes from the payload's `created_at`. We do not fill it from `webhook-timestamp`, which Anthropic re-stamps so that retries clear the SDK's five-minute freshness check and which therefore dates the attempt.

**No sequence column.** Insertion order would be arrival order, and arrival order is not occurrence order. A row for `session.status_idled` may be written before the row for `session.outcome_evaluation_ended`, and a `.deleted` row before its `.archived` counterpart. The worker never infers state from neighboring rows. It fetches the resource named by `resource_id` and stores what it finds, except after a `.deleted` event, where nothing remains to fetch and the event is final.

**No detail columns.** The body is thin by design: an event type and resource IDs. It carries no `outcome_evaluations` and no credential secrets, so there is nothing of that kind to persist from the request. Anything beyond the notification comes from the fetch.